# Review questions with answers: Linked billing rules

These exercises cover Linked billing, a beta feature of Claude Platform OAuth. An operator registers an OAuth app, and customers link their Claude organizations to pay for Claude API usage in the operator's product.

**1. At what point does a developer agree to the Linked Billing Beta Terms?**
When creating the app.

**2. A prospect has a Claude subscription but no Claude API access of its own. What happens when it tries to link?**
It can't link. Eligibility requires paying Anthropic directly for API usage with prepaid credits or invoiced billing.

**3. An operator's organization reaches its usage tier's monthly spend cap. Do customer-paid requests continue?**
No. The Claude API refuses all of that organization's requests with `enforced_spend_limit_reached`. The customer-paid usage didn't contribute to reaching the cap, but it's blocked with the rest.

**4. Anthropic has limited an organization to billing customers, so every model request must bill a linked user profile. May it run Message Batches at its own cost?**
No. It can't pay for requests itself, and features unable to bill a customer, including Message Batches and Claude Managed Agents, are closed to it. Anthropic support or the organization's account team, where one exists, handles questions about the limit.

**5. That same organization bills a user profile linked to the organization that owns the app. Last month it worked, and now it returns `linked_billing_required`. What is the first thing to check?**
The app's status. Such requests are allowed only while it's **Testing**.